**Q: I've sat through plenty of vendor webinars. I take it Anthropic's "Getting Started with Claude Design" just argues that Claude Design beats a normal chat tool at everything?**

That isn't how Anthropic describes the session. The on-demand webinar has a part on when to use Claude Design, and it covers both sides of the comparison: where Claude Design beats a general chat tool, and where it doesn't. The comparison spans four kinds of work: decks, one-pagers, social graphics and mockups. Anthropic's stated view is that not knowing when to use Claude Design is one of two gaps that most teams have, the other being that they haven't imported their design system.